**Intuit Mailchimp plugin for Claude: how many tools, and what are they called?**

The Intuit Mailchimp plugin, which the Claude marketplace lists for creating marketing campaigns, shows 12 tools on its page. In the order given there, the tool names are:

1. `campaign-planner`
2. `edit-campaign`
3. `save-to-mailchimp`
4. `get-email-themes`
5. `replace-image`
6. `edit-text`
7. `apply-theme`
8. `set-active-campaign`
9. `get-enrichment`
10. `get-campaign-content`
11. `generate-image`
12. `scrape-product-images`

Three of the names refer to images (`replace-image`, `generate-image` and `scrape-product-images`), and two refer to themes (`get-email-themes` and `apply-theme`). Four contain the word "campaign": `campaign-planner`, `edit-campaign`, `set-active-campaign` and `get-campaign-content`. The remaining three are `save-to-mailchimp`, `edit-text` and `get-enrichment`.